`anthropic-version` and `anthropic-beta` are the two optional headers defined for the List Workspaces endpoint (`GET /v1/organizations/workspaces`) in the Claude API's beta organization API. The first takes a string, such as `2026-10-21`. The second takes an array of AnthropicBeta values. This call sends the version header and omits the beta header.

```bash
curl https://api.anthropic.com/v1/organizations/workspaces \
    -H 'anthropic-version: 2026-10-21' \
    -H "Authorization: Bearer $ANTHROPIC_API_KEY"
```